Trimming old messages, summarizing in your own code, letting Claude continue while that code summarizes in the background, and pausing after threshold compaction to retain recent turns all share one outcome on the Claude API. In each case, the thinking in the turns that remain no longer counts as valid on a model with preserved thinking, Claude Sonnet 5.6 for example. The third case concerns the turns generated during the summarizing, and the first concerns whatever follows the cut. The test that all four fail is the prefix check, which matches sent-back thinking against its original conversation.